**Shared sandbox config for a Claude Code project: builds write to /tmp/build, need npm and our domain. How?**

Add a `sandbox` object to the `.claude/settings.json` that your team commits at the top of the repository:

```json
{
  "sandbox": {
    "enabled": true,
    "filesystem": {
      "allowWrite": ["/tmp/build"]
    },
    "network": {
      "allowedDomains": ["registry.npmjs.org", "*.example.com"]
    }
  }
}
```

Setting `enabled` to `true` makes Claude Code sandbox commands. Under `filesystem`, `allowWrite` makes the build directory `/tmp/build` writable. Under `network`, `allowedDomains` pre-allows the npm registry and example.com. Swap `*.example.com` for your own domain, and change the path if your builds write elsewhere. This is a plausible example to adapt, not a recommended baseline.